**Where do I get the input schema for Claude's text editor tool? Every tool needs one, and I'd like to add a field of my own.**

This tool is an exception on both counts. The text editor tool in the Claude API is schema-less: other tools need you to supply an input schema, but this one's schema is built into Claude's model. You don't provide it, and you can't modify it, so adding a custom field to it isn't possible.

For Claude 4 and later models, a type and a name are enough to declare it in a Messages API request, shown here in Python:

```python
tools=[{"type": "text_editor_20250728", "name": "str_replace_based_edit_tool"}]
```

Your work is on the execution side: writing code that carries out the `view`, `str_replace`, `create` and `insert` commands that Claude sends.